**Calling a Go tool from a skill without extra tooling**

An Agent Skill that needs a Go tool such as goimports or golangci-lint can have the agent compile and execute it in one step, using only what Go itself provides. The package path in the skill's `SKILL.md` instructions ends in either a fixed version like `@v0.28.0` or `@latest`, so the intended version is stated outright. The subcommand that does this is `go run`, which is part of the `go` command.

```bash
go run golang.org/x/tools/cmd/goimports@v0.28.0 .
go run github.com/golangci/golangci-lint/cmd/golangci-lint@v1.62.0 run
```